# Five mistaken beliefs about customer-managed keys on Claude Platform

A customer-managed key (CMEK) lives in your AWS KMS, Google Cloud KMS, or Azure Key Vault, and Anthropic encrypts your data with it on each workspace where it is attached. These beliefs about it are wrong.

**"Disabling the key cuts off everything instantly."** Once the key has taken effect, requests to the workspace start failing up to an hour after you revoke or disable it. Anthropic's ability to decrypt the protected data ends within about an hour of disabling.

**"Revoking the key erases the data."** Revoking or disabling deletes nothing, and reads that already happened stay done. A small set of records also sits outside the key.

**"Everything in my bucket is under the customer-managed key."** When a workspace also uses customer-owned storage (a bucket you own), Transcripts and Safety Cases stored there are encrypted only by the bucket's separate key.

**"Rotation means attaching a fresh key."** Rotation of key material within the same key is supported. Swapping in a different key is not, and neither is detaching the current one. To use another key on Claude Platform, create a new workspace. The permanence has a further effect: the workspace can't switch to **Legacy ZDR**.

**"Encryption is the only thing that changes."** Attaching a key can also turn on Access Transparency for that workspace, and you can't turn Access Transparency off.